A user who expected Claude Code's fullscreen rendering (a research preview) but landed in the classic renderer may wonder whether an earlier crash at startup caused it. After two failed starts, later sessions print no explanation, so the answer has to be requested. It appears on the `Current renderer` line, which mentions the failed start while that remains the reason. The command that prints the line is `/tui`, typed alone without `fullscreen` or `default` after it.